Eight times as much code per quarter: that was the average output of Anthropic's software engineers compared with the 2021 to 2025 period, as reported on July 21, 2026. At that pace, security processes such as reviews and monitoring would turn into bottlenecks unless they scaled too, a point the author tied to Amdahl's Law. The figure and the argument come from Anthropic Deputy CISO Jason Clinton, writing in "How Anthropic secures its AI-native software development lifecycle."